Workflows and agents are the two main architectural patterns for AI-powered applications built with Claude. A workflow is a predefined series of calls to Claude, while an agent gives Claude a set of basic tools and lets it plan how to use them. Developers need to choose between the two, and each one comes with distinct advantages and trade-offs that make it suitable for different scenarios.